**Detecting a structured outputs response that doesn't match its schema**

Even with a JSON schema attached through structured outputs on the Claude API, a response occasionally fails to conform to it. This is uncommon. To find out when it has happened, read the response's `stop_reason` field. Models later than Claude 5.5 can flag the mismatch there, and the value to look for is `schema_enforcement_failed`.